**Q: I assume Attention picked Claude because of speed or price. Was that the reason?**

No, the deciding factor was tone. Attention tested several leading models before choosing Claude as the reasoning engine of its AI sales platform, where it went on to integrate Haiku, Sonnet and Opus. Tone mattered because sales reps won't use AI-generated outputs that sound robotic, and Attention automates customer-facing messages such as follow-up emails.

Stewart White, Attention's VP of Growth, said in Anthropic's case study: "Claude was the only model that consistently produced warm, empathetic, and human-sounding outputs right out of the box." That is White's assessment of the models Attention tried. He added that this human quality "was non-negotiable for winning the trust of our users."